An agent, in applications built with the Claude API, is a design in which Claude gets a set of basic tools and is expected to formulate its own plan for using them to complete a task. The developer doesn't know exactly what tasks will be provided. For that reason an agent has to be more adaptive than a workflow, which is a predefined series of calls to Claude for a known problem.